**Conversation and session counts in Get Connector Usage**

`distinct_conversation_connector_used_count` is reported by `chat_metrics` and `chat_cowork_unified_metrics.chat` in rows from the beta Get Connector Usage endpoint (`GET /v1/organizations/analytics/connectors`, Claude Enterprise plan, `read:analytics` scope). `distinct_session_connector_used_count` is reported by `claude_code_metrics`, `cowork_metrics`, each Office product in `office_metrics`, and `chat_cowork_unified_metrics.sessions`.

```json
"chat_metrics": { "distinct_conversation_connector_used_count": 0 },
"claude_code_metrics": { "distinct_session_connector_used_count": 0 }
```

The `chat_cowork_unified_metrics` object is omitted where Chat and Cowork unified is not available, and its counts are null in date-range mode where they cannot be computed.